An apartment-maintenance app exposes a URL that Anthropic calls when there is agent work to pick up. The developer's makeshift protection is a hard-to-guess path, and he would prefer proof that each call is authentic.

Claude Managed Agents self-hosted setups that wake workers from webhooks have a dedicated credential for this. `ANTHROPIC_WEBHOOK_SIGNING_KEY` holds a value of the form `whsec_...` and is used to verify webhook signatures. Set it as an environment variable on the service that receives the calls, then verify each one with `client.beta.webhooks.unwrap()`. The SDK reads the variable automatically, so the handler doesn't need to load the key itself.

The signing key matters only for webhook-driven wake. A worker that stays on and polls with `EnvironmentWorker.run()` has no use for it. It is also distinct from `ANTHROPIC_ENVIRONMENT_KEY`, the `sk-ant-oat01-...` key that grants access to the environment's work queue.